An empty builder chain is enough to give a Claude API request the memory tool in Java:

```java
.addTool(MemoryTool20250818.builder().build())
```

Regex tool search has one extra step in the Anthropic Java SDK, a `.type(...)` call that receives a constant from the class's nested `Type`:

```java
.addTool(ToolSearchToolRegex20251119.builder()
    .type(ToolSearchToolRegex20251119.Type.TOOL_SEARCH_TOOL_REGEX_20251119)
    .build())
```

Neither tool is in beta. Import both classes from `com.anthropic.models.messages` and send the request with `client.messages()`.